**Lab exercise: annotate a prompt builder for Claude API cost**

The Python below assembles values that a help desk application later sends to the Claude API. It contains no SDK calls.

```python
from datetime import datetime

def build_inputs(request_id, screenshot_path):
    manual = open("product_manual.txt").read()
    system_prompt = (
        f"Request {request_id} at {datetime.now()}.\n"
        f"You answer help desk questions.\n{manual}"
    )
    screenshot = open(screenshot_path, "rb").read()
    max_tokens = 8000
    return system_prompt, screenshot, max_tokens
```

**Task.** Mark every line that belongs in a cost profile, then list what this function cannot tell you.

**Model answer**

1. The first line of `system_prompt` interpolates a request ID and a timestamp. Dynamic values in the prefix (the system prompt and tool schemas) are a finding. Record them along with the total size of the prefix.
2. `manual` places the whole product manual in every request. Inlined reference material is one of two kinds of bulky input to look for.
3. `screenshot` is read and passed on unchanged. Images, PDFs and large files that reach the context at full size are the second kind.
4. `max_tokens` is 8000. Note the setting, then find out how long visible responses really are. Both go into sizing output spend.

**What remains.** The function touches four areas of a code-based estimate: prefix, reference material, media and output. Seven others need different parts of the application: tools, the agent loop, Managed Agents dynamic workflows, model and effort, caching, latency tolerance and price modifiers such as parameters billed at a premium.